# `--use-stored-auth` and rotating refresh tokens

`--use-stored-auth`, the MCP Inspector CLI flag that reuses a saved OAuth login, exercises a stored refresh token on every run because the stored entry records no expiry. With rotating (single-use) refresh tokens this opens two narrow failure windows. Two concurrent invocations against the same state file can race for the token, and a crash between a successful refresh and the write-back leaves the rotated token unsaved. Both are unlikely. To recover, re-authorize in the web client.